**I'm writing both a client and a server for stateless MCP. I assumed `server/discover` is the new handshake, so my client has to call it first, right?**

No. SEP-2575, the Model Context Protocol proposal created 2025-06-18 to make MCP stateless, put the obligation on one side only. Your server MUST implement `server/discover`, the RPC that reports its protocol versions and capabilities. Your client MAY call it, but nothing requires that, and it is free to send any other RPC as its very first request without ever touching discovery.

In practice, your server can't assume a discovery call came earlier. SEP-2575 is a Final proposal kept for historical reference, so confirm these rules against the current MCP specification before shipping.